A freelance editor started using Claude under an old email address and has now created a second personal account with a new one. He downloads his chat history from the first account and looks for somewhere to upload it in the second.

There is no such option. Data from a Claude data export can't be imported into another personal Claude account, and Anthropic doesn't support migrating data between personal accounts. The export still gives him his conversation data and account data as a download, but it won't fill the new account. A different path exists for people joining a Team or Enterprise organization, who can bring much of their work into its workspace if both use the same email address. That path doesn't apply to two personal accounts.